# How to Find the Gaps in an MCP Tool Description

When an MCP tool's description omits a limit or an input convention, Claude must guess, and a wrong guess may raise no error. Consider `find_available_rooms`, a room-booking tool that ignores equipment and reads `hour` on a 24-hour clock. If neither fact is written down, a request for a projector room at 2 p.m. could end with a projector-less room booked for two in the morning. These steps locate such gaps.

1. **Write down four things.** Record what the tool does, when to use it, what it can't do, and which values each input expects. The first three belong in the tool description.
2. **Collect likely requests.** List things people will probably ask Claude.
3. **Try each request against the description.** Note where Claude would have to guess, then add a sentence that closes the gap.

The starting description is "Find rooms that are available for one hour and seat enough people."

| Request | Risk | Sentence to add |
|---|---|---|
| "Book me a room for six people." | Claude might call `book_room` first, without the room ID only this tool provides. | Use this tool to get a valid room ID before calling book_room. |
| "Who booked the boardroom at 2 p.m.?" | Claude might call this tool, which shows only unbooked rooms. | Do not use this tool to see who booked a room. |
| "Find me a room with a projector." | Claude might assume the results have projectors. | It returns each room's ID, name, and seat count but no equipment details. |

4. **Assemble the result.** The original sentence followed by those three additions, in that order, is the finished description. In the MCP Python SDK it is written as the tool function's docstring. It now states the job, the right and wrong situations for the tool, and a limit Claude could not otherwise see.